Working prototypes of websites, applications or user interfaces can be built by Claude Code from designs made in Figma, according to Anthropic's October 2025 explainer on the Model Context Protocol (MCP). For this to work, Claude needs access to the designs inside Figma. That access comes from an MCP-powered integration called the Figma Connector.